One DNS record, added where the domain was bought, is the change a user makes to send their domain to a destination like their Linktree. WeInc supplies that record and also issues the secure https certificate, after the user has asked Claude in chat to point the domain. WeInc's listing claims that Claude completes the setup in seconds. This is how the Claude plugin called Domain for Anything by WeInc operates.